**Our HTTP wrapper adds beta headers globally. Should I put the Linked billing one there so that profile creation and everything else works?**

That isn't necessary. Linked billing, the feature that bills Claude API requests to a customer's own Claude organization, is in beta on the Claude API, and its beta header is `user-profiles-billing-2026-10-01`. The only requests that need it are those that send `billing_policy`. A call without `billing_policy` doesn't require the header, so your wrapper can attach it conditionally: check whether the request includes `billing_policy`, and add `user-profiles-billing-2026-10-01` when it does. Because the feature is in beta, endpoints, parameters and behavior can still change, which makes it sensible to define the value in one place.